**Cleaning up when a Kotlin MCP chatbot finishes**

Three things need shutting down when the Kotlin chatbot from the Model Context Protocol (MCP) tutorial "Build an MCP client" is done: the MCP client stored in `mcp`, the launched server held in `serverProcess`, and the Anthropic Java SDK client stored in `anthropic`. They are handled in exactly that order, with the MCP call wrapped in `runBlocking`. This sequence sits in the `close()` override that the `MCPClient` class provides as an `AutoCloseable`.

```kotlin
override fun close() {
    runBlocking {
        mcp.close()
    }
    serverProcess?.destroy()
    anthropic.close()
}
```